A Go developer keeping an older Claude desktop agent alive sets `Betas` to carry the header value, as does a C# developer. Java code calls `.addBeta()`, Rust code calls `.add_beta()`, and the remaining SDKs use `betas`. In every language the request goes through the SDK's beta namespace instead of the standard client. This setup belongs to `computer_20251124` (header `computer-use-2025-11-24`) and `computer_20250124` (header `computer-use-2025-01-24`), the earlier beta computer use versions, whose parameters appear in the beta Messages API reference.